# Error Design in the Anthropic SDK for Rust

The anthropic-sdk-rust repository holds Anthropic's Rust client for the Claude API. Its contributor guide, CLAUDE.md, sets out error rules that it lists among those every client library shares.

The first rule concerns callers. When a caller may want to handle a failure separately, that failure has a type or value to match on, in keeping with the SDK's existing error design. Contributors reuse the existing error types before adding one, although a family of related failures can have its own type. The original error stays attached as the cause.

Errors for API responses come from generated code. It maps a response by HTTP status and, where the API spec declares error codes, by code. A code unknown to this version of the SDK gets the error for its status. Since these errors are generated from the spec, nobody hand-writes one, and a new one is a spec change.

Error text is meant to be acted on. A message names the option, where its value came from, and the fix. Every failed check has its own message, which includes the actual value unless that value is a secret. Code must never use the text to tell failures apart, because the wording changes without notice.

Two options that conflict produce an error rather than a warning. There is a compatibility limit, however: rejecting an option that the SDK used to ignore is a breaking change, so the option is deprecated first. Secrets stay out of errors, logs and debug output, and library code never prints to stdout.